"Chain prompts" is the advice Claude Platform gives developers who want steadier results on a complex task. In a prompt chain, the developer breaks the large task down into smaller, consistent subtasks and writes a separate prompt for each. No prompt in the chain covers more than a single subtask. Chaining is one of several prompting techniques for increasing the consistency of Claude's output, along with specifying an exact output format, constraining with examples, and grounding answers in retrieval.